`make_options`, in the `shopping_agent_sdk` package of `anthropics/commerce-agents`, accepts `config`, `session_id`, `user_id`, `max_turns` and `skills_dir` in addition to `backend`. The `skills_dir` argument points to a project's own skills directory, replacing `../skills`. The toolset returned alongside the options keeps the session's provenance state and an in-memory `MemoryStore`. A host that has durable memory builds the toolset itself and then assembles the options the way `agent.py` does:

```python
ShoppingToolset(memory_store=...)
```